A translation startup serves some customers through an Anthropic-operated platform and others through a partner-operated one, and both configurations name Claude Sonnet 4.5. An engineer reviewing them needs to know whether the model's availability is the same in each place.

The two can differ. Claude Sonnet 4.5 is retired on Anthropic-operated platforms, so that configuration needs a different model. Anthropic's Model deprecations page gives the retirement date and the recommended replacement. Partner-operated platforms set their own retirement schedules, which means the second configuration depends on that partner's timeline and has to be checked there.

One feature deserves attention during the switch. Context awareness, in which a model tracks its remaining context window and manages tasks against the space left, exists only on Claude Sonnet 4.5 and Claude Haiku 4.5.